**An unexpected server kind in a status report**

Kofi's admin dashboard lists how each of his agent's tool servers is set up. His code handles four kinds, and one day an entry arrives that matches none of them.

When the Python Agent SDK's `get_mcp_status()` reports an MCP server's configuration, the type is `McpServerStatusConfig`. It is the union of the stdio, SSE, HTTP and SDK variants plus a fifth, `McpClaudeAIProxyServerConfig`, for servers proxied through claude.ai. That variant has three fields: `type` (`"claudeai-proxy"`), `url` (a string) and `id` (a string).

```python
def describe(config):
    if config.get("type") == "claudeai-proxy":
        return f"via claude.ai: {config['id']} at {config['url']}"
    return config.get("type", "stdio")
```

The `claudeai-proxy` variant is output-only. Kofi should handle it when reading status, but it isn't among the `McpServerConfig` shapes that he writes himself.